A 24/7 availability requirement and rapid scaling during peak periods are two indicators for using Claude in customer support. On availability, Claude can offer support at all hours without fatigue, while staffing human agents for continuous coverage can be costly and challenging. On scaling, Claude can absorb a sudden rise in query volume with no need to hire and train additional staff.